Choose a folder and an environment that you don't mind exposing before you try the orchestration mode example for the Claude API, a Python script in which a lead agent hands subtasks to parallel subagents. Nothing isolates the commands that the model writes from your own computer, and the fan-out puts multiple command-running agents to work simultaneously. Treat the script as a local experiment, and build in a sandbox before reusing it for more than that. The component behind this exposure is the example's bash tool.